Every Monday a grant writer starts a new conversation with Claude, and every Monday he attaches the same funder guidelines and the same style sheet again. He'd like to provide them once.

Claude has two places for uploads: an individual chat, or the Files section of a project. Files in a project's Files section serve as persistent reference across conversations, which suits documents he needs week after week. He should upload the guidelines and style sheet there and hold his conversations in that project. A draft that matters for one discussion can still go into that single chat.

Project files have their own limits: 30MB per file, with total content that fits within Claude's context window.